Strict liability for patent infringement, with enhanced damages for willfulness, is the risk that a non-lawyer is warned about before acting on a first look at potentially blocking patents. Launching a product, continuing to sell it, or investing in it on that research alone carries legal consequences, so patent counsel has to evaluate first. This warning is the non-lawyer gate of `/ip-legal:fto-triage`, the freedom-to-operate triage skill in Anthropic's claude-for-legal ip-legal plugin. It applies when Claude checks `## Who's using this` ahead of output and finds the Role set to Non-lawyer, and it labels the result a research triage rather than legal advice.